**`AWS_BEARER_TOKEN_BEDROCK` and the `ant` CLI**

`AWS_BEARER_TOKEN_BEDROCK` is the environment variable that changes how the `ant` CLI authenticates when it calls Claude on Amazon Bedrock. While it is unset, `ant` signs each Bedrock request with credentials from the default AWS credential chain. That signing behavior does not apply once the variable is set. The latest version of `ant` targets Bedrock's `bedrock-runtime` endpoint when you set `ANTHROPIC_BEDROCK_REGION` or pass `--bedrock-region`.